**Practice problems with solutions: organizing Claude Models on Google Cloud (Anthropic managed)**

These problems concern the offering in which Anthropic runs the Claude API and a Google Cloud project provides access to it.

**Problem 1.** Setup has just finished. How many workspaces exist, and can you rename what's there to "Staging"?

*Solution.* There is one, the Default Workspace, and it can be neither renamed nor archived. Open the Claude Console, go to **Settings > Workspaces** and create a second workspace. That one can be renamed or archived later.

**Problem 2.** A project has workspaces A and B. A script uploads a file in a request that carries B's workspace ID. Which workspace owns the file?

*Solution.* Workspace B owns it. Each workspace has a distinct ID, and files, skills, batches, Claude Managed Agents sessions and other workspace resources go to the workspace whose ID was set for the request.

**Problem 3.** Priya holds the IAM role `roles/claude.user` on the project and normally works in workspace A. Does her role cover workspace B?

*Solution.* Yes. Roles are granted on the project, so hers applies to A, B and any other workspace there.

**Problem 4.** The mobile and analytics teams must have separate access. What should the administrator create?

*Solution.* Each team needs its own Google Cloud project, because a workspace per team wouldn't separate access. A project comes with its own Anthropic organization, so the setup steps are run again in each project from step 2 onward. Step 2 enables `claude.googleapis.com` and `anthropic-managed-claude.cloudpartnerservices.goog`.